**Compatibility sheet: can this deployment use Claude task budgets?**

A task budget gives Claude an advisory token allowance for a full agentic loop, the sequence of thinking, tool use and output that answers a request. On a supported model, a running countdown lets Claude prioritize its work and finish gracefully, such as by summarizing findings or reporting progress, so that a long task is not cut off mid-action. Three checks tell you whether a deployment can use it.

**Check 1: platform.**

| Platform | Status |
|---|---|
| Claude API | beta |
| Claude Platform on AWS | beta |
| Claude Models on Google Cloud (Anthropic managed) | beta |
| Claude Models on Google Cloud (Google managed) | beta |
| Microsoft Foundry | beta |

All five supporting platforms list the feature as beta.

**Check 2: model.**

| Family | Supported model names |
|---|---|
| Fable | `claude-fable-5`, `claude-fable-5-1`, `claude-fable-5-2` |
| Haiku | `claude-haiku-5-5` |
| Mythos | `claude-mythos-5`, `claude-mythos-5-1`, `claude-mythos-5-2`, `claude-mythos-preview` |
| Opus | `claude-opus-4-7`, `claude-opus-4-8`, `claude-opus-5`, `claude-opus-5-5`, `claude-opus-5-6` |
| Sonnet | `claude-sonnet-5-5`, `claude-sonnet-5-6` |

Match the exact model name, because support is listed per model.

**Check 3: request shape.** A Claude API request needs two additions. The `task_budget` object goes inside `output_config`, and the beta header `task-budgets-2026-03-13` accompanies the request. In the Python SDK, both are arguments to a `client.beta.messages` call such as `client.beta.messages.stream`:

```python
output_config={
    "task_budget": {"type": "tokens", "total": 64000},
},
betas=["task-budgets-2026-03-13"],
```

For example, a deployment that runs `claude-sonnet-5-5` on Microsoft Foundry passes the first two checks, under beta status.